`/ai-governance-legal:aia-generation` runs an AI impact assessment, abbreviated AIA. It belongs to the ai-governance-legal plugin in the anthropics/claude-for-legal repository. The assessment it produces is structured and includes a regulatory classification along with recommended conditions. The example the plugin gives for it is a high-risk use case. The assessment is a draft for attorney review, as all of the plugin's outputs are.

```
/ai-governance-legal:aia-generation
```